A person may still be looking at an approval prompt for a tool call when a different client approves that call in the same Claude Managed Agents session. The prompt does not stay open waiting for a second answer. With the reference custom tool loop for the TypeScript SDK (beta sessions API), the open prompt ends once an allow is the call's decision, which is set by the first processed `user.tool_confirmation` event.